**New to custom tools here. My Claude Managed Agents agent invoked my `send_invoice` tool. Is there anything to check before I actually run it?**

Yes, read one field first. The invocation reaches you as an `agent.custom_tool_use` event, and that event carries `evaluated_permission`. Its value tells your client whether it should run the call and reply with `user.custom_tool_result`, the event that delivers a custom tool's output to the session.

The order is: receive `agent.custom_tool_use`, inspect `evaluated_permission`, and only then execute the function and send the result if the field says to. The event's arrival alone is not the go-ahead, and for a tool with side effects such as sending an invoice, skipping the check could mean running a call that should not have run. Results go to `POST /v1/sessions/{id}/events`.